Letting Claude do the work of upgrading an existing project to Claude Opus 5.6 takes a one-line prompt, `/claude-api migrate this project to claude-opus-5-6`. A developer who would first like to read about the breaking points, with no edits made to the project, sends `/claude-api list what breaks moving to claude-opus-5-6. Don’t edit code.` instead. The migration and the read-only check both start with `/claude-api`.